**Two transcripts in parallel columns: standard feature?**

*I assumed any proper results page for a Claude API eval hillclimb has to let you read the baseline's conversation next to the new variant's. Is my page incomplete without that?*

It's complete without it. On a custom results page built in addition to `report.html`, a side-by-side transcript view is an extra, added when the user asks for one. By default, transcripts stay as links, since inlining them makes the page balloon across cases, repeated attempts and rounds. If someone does request the view, the held-out rule still holds: transcripts from the test split are never quoted or embedded, only linked.